A video, photo or projected image that the teacher shows to the class is named in two places, both inside the lesson plan: the Materials list and the phase script where it is used. Student pages hold nothing beyond their printed content, and no document includes an offer or a pointer back to the chat conversation. The skill that sets these boundaries for Claude is `k12-lesson-plan-creation`, included with Claude for Teachers.